"The job says it's done, so why do some worksheets have no answer key?" asks a teacher using a math worksheet generator. The developer had marked every worksheet complete as soon as the bulk Claude job reported that it had finished.

The Message Batches API on Claude Platform reports state at two levels, and the code read only one. The batch's `processing_status` describes the batch as a whole: `"ended"` when it is complete, or `"canceling"` after a cancel call. What happened to a single request is in `result.result.type`, which is `"succeeded"`, `"errored"`, `"canceled"` or `"expired"`. In TypeScript:

```typescript
const batch = await client.messages.batches.retrieve(messageBatch.id);
if (batch.processing_status === "ended") {
  for await (const result of await client.messages.batches.results(messageBatch.id)) {
    if (result.result.type !== "succeeded") console.log(result.custom_id);
  }
}
```

The first check decides when to read results. The second finds the worksheets whose answer keys are missing.